The brand-review skill in Anthropic's Marketing plugin treats voice and tone as two different things. The brand voice stays consistent wherever the brand communicates. Tone, which the skill defines as "the emotional inflection applied to the voice", adapts to context. The skill describes this adaptation along two lines: by channel, such as a blog or a press release, and by situation, such as a product launch or an outage.